**Q: New to Claude task budgets. How do I pick a starting number?**

Measure first. Run your tasks with no budget, record the tokens each one spends, and take the 99th percentile of that per-task spend as the starting value. Then test higher or lower values against your eval.

A task budget is an advisory token budget that the model sees and paces itself against. In Anthropic's measurements on coding, tightening it lowered pass rate by a few points while cost per task dropped by a much larger share. The price in pass rate grows as the budget gets tighter, so change it one step at a time. The feature is in beta, needs streaming, and is supported on only some current Claude models.